`ANTHROPIC_ORGANIZATION_ID`, `ANTHROPIC_SERVICE_ACCOUNT_ID` and `ANTHROPIC_WORKSPACE_ID` are three of the five environment variables that the Anthropic Python SDK reads for file-based SPIFFE authentication to the Claude API. The other two are `ANTHROPIC_FEDERATION_RULE_ID`, holding the federation rule's `fdrl_...` ID, and `ANTHROPIC_IDENTITY_TOKEN_FILE`, the path where spiffe-helper writes the JWT-SVID identity token (for example `/var/run/secrets/anthropic.com/token`). With them set, the client needs no credentials argument:

```python
import anthropic

client = anthropic.Anthropic()

message = client.messages.create(
    model="claude-opus-5-6",
    max_tokens=1024,
    messages=[{"role": "user", "content": "Hello, Claude"}],
)
```